# The `disable-model-invocation` Field in Claude Code Slash Commands

A Claude Code slash command is a Markdown file holding a prompt, optionally preceded by YAML frontmatter: metadata placed between two `---` lines. One frontmatter field, `disable-model-invocation`, decides who may start the command. It is documented in `frontmatter-reference.md`, part of the command-development skill in the plugin-dev plugin of Anthropic's `anthropics/claude-plugins-official` repository.

Commands can be started in two ways. A user can type `/command` by hand, or Claude can invoke the command programmatically through the SlashCommand tool. The field exists to block the second route. It is a Boolean, it is not required, and its default is false. Switching it on takes one line:

```yaml
disable-model-invocation: true
```

With the default of false, both routes are open. The SlashCommand tool can see the command, Claude can call it programmatically, and a person can still run it manually.

With the value true, only the manual route remains. The command is withheld from the SlashCommand tool and runs only when a user types `/command`. The reference calls this setting "Safer for sensitive operations".

Three kinds of command suit the setting, according to the reference. Manual-only commands require user judgment, as in approving a deployment to production. Destructive operations have irreversible effects, as in deleting all test data. Interactive workflows need user input, as in a setup wizard. The destructive case is written like this:

```yaml
---
description: Delete all test data
disable-model-invocation: true
---
```